A total of 350+ sources is available through Windsor.ai, by the count given in a Claude marketplace listing on claude.com. Among those named there, beyond the main ad and social platforms, are Shopify, Amazon, Google Merchant Center, Stripe, HubSpot, Salesforce, GoHighLevel, LinkedIn, Threads and Microsoft Ads. The listing belongs to the Windsor.ai Ads and Marketing Data plugin, which says it covers these together with the remaining Windsor.ai sources.